Two teammates compared their Claude Code transcripts while working on the same large codebase. On Lena's Mac, file and text searches showed up as shell commands. On Omar's Windows machine, they still appeared as dedicated search tools. They wanted to know why the two differed.

The cause is a change in Claude Code 2.1.117. Native builds on macOS and Linux replaced the `Glob` and `Grep` tools with embedded `bfs` and `ugrep`, which are available through the Bash tool. Anthropic's changelog gives the reason as faster searches without a separate tool round-trip.

The change was limited by platform and by install method: Windows builds and npm-installed builds were unchanged. Omar's Windows copy therefore kept `Glob` and `Grep`, as would an npm-installed copy on Lena's Mac.